The Voila API plugin in the Claude plugin marketplace documents how The Despatch Company's Voila API integrates with third-party platforms. Its listing names five of them as examples: Sorted, Peoplevox, Mintsoft, Veeqo and JD. Third-party integrations form one of the nine categories of endpoint documentation that the plugin includes, next to categories such as authentication, couriers and tracking.